**Worked example: typing the columns for a contract review**

Suppose in-house counsel wants the same questions answered across a target company's contracts. The `tabular-review` skill in Anthropic's `corporate-legal` plugin (repository `anthropics/claude-for-legal`) was built for this kind of M&A diligence, though it also serves other batch reviews such as vendor contract audits and lease portfolios. It returns one row per document, one column per data point, and a citation for every cell.

The skill has Claude first confirm the documents, the columns and the output destination. Counsel could begin from `--template ma-diligence`, currently the listed template in `references/`, or describe columns for Claude to type, as here:

| Column | Type | What the cell returns |
|---|---|---|
| A defined term | `verbatim` | Exact quote, character for character |
| Assignment | `classify` | "sole consent", "consent not unreasonably withheld" or "silent" |
| Effective date | `date` | ISO date |
| Notice period | `duration` | Number and unit |
| Cap | `currency` | Number and currency code |
| Page reference | `number` | Bare number |

No column uses `free`, the short free-text summary, because the other types fit every question. The skill reserves `free` for cases where they do not, since it is the type that drifts.

Claude writes the typed schema to `.review-schema.yaml` and confirms it with counsel. A sample run on 3–5 documents follows, then any adjustments and a second confirmation, all before the full set is processed.

When more contracts arrive later, `--schema` reuses the file instead of building a new one, which is useful for re-runs and incremental additions:

```
/corporate-legal:tabular-review --schema .review-schema.yaml --docs ./vdr/02-Contracts/
```